# Decision guide: can this MCP tunnel Secret be deleted?

Before removing a Kubernetes Secret from a Claude Enterprise MCP tunnel namespace, find its name below.

**`tunnel-connect`: no.** Keep it in every install.

**`tunnel-ca` or `tunnel-tls`: not while `values.yaml` refers to it.** The **Your own CA** option names `tunnel-ca` in `certificates.caSecret`, and the **Your own server certificate** option names `tunnel-tls` in `certificates.serverCertSecret`. As long as the name appears there, the Secret stays.

**`mcp-tunnel`: no, if the install uses a setup token or your own CA.** Under those two options it contains the key of the certificate authority (CA), and that key renews the proxy's server certificate.

**`tunnel-setup`: yes, once setup has passed.** It stores the setup token, an Owner-created credential that adds a CA through the tunnel certificate API (beta).

```bash
kubectl -n mcp-tunnel delete secret tunnel-setup
```

Delete it first, then have an Owner revoke the token, because deleting the Secret revokes nothing. Don't edit `certificates.setupTokenSecret` afterward. The value stays as it is, and later upgrades and syncs succeed with the Secret gone.

## When Argo CD manages the install

A Secret can also disappear without anyone typing a delete command. An Argo CD prune could remove `tunnel-ca` if it were one of the Application's manifests, so installs with **Your own CA** keep it outside them. The setup token's Secret stays outside for a different reason, which is timing: the setup component runs before Argo CD applies the manifests.

## What else to keep

Two values outside the cluster need the same care. Store the chart version and the chart digest next to `values.yaml`, since each later change needs both.